**Error breakdown table in the Claude connector directory developer portal**

The error breakdown is a table that the Claude directory developer portal (claude.ai/directory/manage) shows for a published remote MCP server. It reports three time windows: 1 day, 7 days, and 30 days. For each window it lists total calls, the overall error rate, the tool error rate versus the request error rate, the HTTP 4xx and 5xx rates, and the top error types. These metrics are in beta, are computed daily, and can lag by up to 24 hours. A time window with fewer than 5 calls is omitted.